**What name should I use when I move a server from another app's `mcpServers` JSON into Claude Code? Mine is keyed as `"docs.search tool"`.**

Normally the entry's key serves as the MCP (Model Context Protocol) server name, so an entry keyed `example` is added as `example`. Your key is the exception. When a key has characters other than letters, numbers, hyphens, and underscores, you choose a name built only from those, and yours has both a dot and a space. Something like `docs-search-tool` works:

```bash
claude mcp add-json docs-search-tool '{"command":"npx","args":["-y","<MCP_SERVER_PACKAGE>"]}'
```

The JSON argument is still the object inside `mcpServers`, without the wrapper.